**Comparing sessions, demos and office hours at Code w/ Claude 2026 Tokyo**

Code w/ Claude 2026 Tokyo listed three ways for attendees to spend their time, and they differed in scheduling, access and language.

*Sessions* had set times on the agenda. They were set to run primarily in English, and the ones given in Japanese were marked as such. "The last mile is the spec" on the Founder stage and "How to integrate Claude into your daily life" on the Builder stage were two of the talks marked as presented in Japanese. Live simultaneous interpretation was available in both directions throughout the event.

*Demos* ran all day. Attendees were invited to drop by for one between sessions.

*Office hours* also ran all day, but attendees had to sign up for them in advance. Their language was fixed: office hours were held in English.

The main practical difference between the two all-day offerings was therefore planning. A demo could be picked up in a gap in the schedule, whereas an office hours slot had to be arranged beforehand.

Part of the event can also be watched afterward. Keynotes, demos and conversations with the teams behind Claude were recorded at Code w/ Claude 2026 Tokyo and are available to replay.